**Q: My Python app gives Claude a `write_file` tool, and I want to watch the file contents appear while they're generated. Where do I switch that on?**

In a manual streaming tool loop on the Claude API, put `"eager_input_streaming": True` in the tool definition. It is a top-level key next to `name`, `description` and `input_schema`. Eager input streaming delivers a tool's input as it is generated, which helps with large values like `contents`. Set it on each user-defined tool.

```python
tools = [{
    "name": "write_file",
    "description": "Write text to a file at the given path",
    "eager_input_streaming": True,
    "input_schema": {
        "type": "object",
        "properties": {
            "path": {"type": "string"},
            "contents": {"type": "string"},
        },
        "required": ["path", "contents"],
    },
}]
```

The server no longer validates eagerly streamed input, so check it yourself before running the tool.